A startup check that confirms what Claude Sonnet 5 can handle before any work is sent needs a programmatic source for that information. So does an admin page that displays the model's limits and capabilities to a team. In both cases the code can ask Claude Platform for the values, and the interface to query is the Models API.